**People use Claude Tag in Slack all day here. Where do those sessions run, and how do I fetch them?**

Fetch them from the remote session endpoints of the Claude Compliance API, which return transcripts of remote sessions for Claude Enterprise. Claude Tag sessions started in Slack are remote sessions, and so are Cowork sessions started on claude.ai web or mobile.

Remote sessions run in the cloud in Anthropic-managed environments. Claude Tag has one more option: its sessions can also run on a self-hosted runner pool. Sessions in the new projects experience count as remote too, wherever they run.

You need a Compliance Access Key with the relevant scope, and these endpoints carry a second request budget on top of the shared Compliance API rate limit.